**I'm setting up a plugin marketplace for my team's Claude Code users and wanted to call it `synced`. Any problem with that?**

You'll need another name. Claude Code identifies each plugin as `<name>@<origin>`, and for a marketplace plugin the origin is the marketplace's own name. Four origin names are reserved for plugins that arrive by other routes: `inline` for plugins loaded for a single session, `skills-dir` for plugins saved under `~/.claude/skills/` or a project's `.claude/skills/`, `synced` for plugins turned on for a claude.ai account, and `builtin` for plugins built into Claude Code. No marketplace can be named any of those four.